**How to approach booking a lesson with PGA – Play Golf in Claude**

PGA – Play Golf is an app in the Claude marketplace's plugins directory that helps a golfer find a PGA of America Golf Professional for personalized coaching. It provides four tools, meaning named actions that the app makes available:

```
book_golf_lesson
get_golf_coach_availability
search_golf_coaches
search_golf_programs
```

The listing gives these tools by name only. The sequence below pairs the names with the uses that the listing describes.

1. **Decide what the match should reflect.** Coaches are matched on goals, skill level, location and schedule, so a golfer can settle those four points first.
2. **Search and compare.** Comparing coach offerings is one of the app's stated uses. Two of the four tools are named for searching: `search_golf_coaches` and `search_golf_programs`.
3. **Check availability.** Viewing when coaches are available is the second stated use, and `get_golf_coach_availability` is the tool whose name corresponds to it.
4. **Book.** The third stated use is booking a lesson that fits the golfer's schedule, which corresponds by name to `book_golf_lesson`.

As an illustration, a golfer who can only take lessons on Saturdays would compare several coaches' offerings, view their availability, and book with one whose open times include a Saturday. The listing's tagline, "Find a golf coach," summarizes the first half of that process.